Killing the shell, waiting for it to exit, starting a new one and answering "Bash session restarted" is one of two branches in a Claude API bash tool handler. The other branch runs a command in the existing session and uses its output as the result. In the Python SDK, both apply only to blocks in `response.content` where `content.type == "tool_use"` and `content.name == "bash"`. The first branch is taken when `content.input.get("restart")` is set, and the second reads `content.input.get("command")`. The sample restart method:

```python
def restart(self):
    self.process.kill()
    self.process.wait()
    self.__init__()
```